A Claude federation issuer for Idira Secure Workload Access (SWA) consists of three fields. `name` labels it, `issuer_url` holds the SWA trust domain's issuer URL, and `jwks` is set to the `discovery` type:

```json
{
  "name": "swa-prod",
  "issuer_url": "https://acme.secretsmgr.cyberark.cloud/api/swa/trust-domains/prod.example.com",
  "jwks": { "type": "discovery" }
}
```

You can type these values into the Claude Console's Connect workload wizard or send them to the Admin API; they are identical either way.